# Anatomy of an analyzer brief

In eval hill-climbing, a Claude-powered app is improved round by round, and a subagent called the analyzer studies cases from the train split and proposes the next change. Its brief has six parts:

1. The previous round's train trace files.
2. The train rows of `results.jsonl`, giving every metric's per-case score.
3. The train rows of `trajectory/scores.tsv`, showing how each case moved across all prior rounds.
4. The current version of the artifact being iterated on.
5. The scope and the off-limits list.
6. The metric this round targets. On round 1 that is the stated goal plus the guardrail metrics that must hold.

Part 1 needs care. The runner writes a trace for every case, held-out test cases included, so handing over `traces/` would expose them. This Python snippet lists only the `vN/traces/<id>_rep<k>.json` files whose id is in `train_ids`:

```python
import glob, json

state = json.load(open("_state.json"))
paths = [p for case_id in state["train_ids"]
         for p in glob.glob(f"v2/traces/{case_id}_rep*.json")]
```

Copying those files to a scratch directory also works. The brief also tells the analyzer to read nothing else under `traces/`.

Traces stay readable when images and binaries live in sidecar files instead of inline base64, which bloats the file and renders as noise. A reference at the matching point in the turn, `![](<path from flow root>)` for an image or a link otherwise, gives the report a thumbnail and lets the analyzer open the original.

The analyzer uses the scores to choose what to read. It might sort by the target metric, diff low against high scorers, correlate across metrics or find cases stuck flat. It returns one proposed change with a short rationale citing specific traces, saved as `vN/change.md`.